**Q: Need to swap credentials on a Claude Tag Bundle from code. Is `read:claude_tag` enough?**

No, changing credentials calls for `write:claude_tag` on your Enterprise Admin API key. Claude Tag is Claude acting as a teammate in Slack, and a Bundle is a named set of access Claude can use in a channel or workspace. In the Claude Tag API, `read:claude_tag` only reads the Slack settings and Bundles. `write:claude_tag` can do the following:

- Change a Bundle's credentials, domains, plugins, repositories, and instructions
- Attach and detach Bundles
- Set up channels and remove them
- Change settings

Add the read scope too if your code looks up Bundles first, because the write scope doesn't cover read endpoints.